**Q: I planned to call my Inference hooks headers `api_key` and `X-Anthropic-Tenant`. Any problem?**

Neither name is allowed. For the custom request headers that Claude Enterprise Inference hooks send to your AI security server, names use standard HTTP token characters with `-` in place of `_`, which rules out `api_key`. `X-Anthropic-Tenant` falls under the reserved `X-Anthropic-*` prefix.

The other reserved names are:

- request-framing headers such as `Content-*` and `Host`
- proxy and cookie headers
- client-address headers such as `X-Forwarded-*`
- the `webhook-*` signature headers

Swap the underscore for a hyphen in the first name, and pick a different prefix for the second. Values have a rule as well: they must be printable ASCII.